Whether the Cowork tab is allowed in a managed Claude Desktop installation is a true-or-false choice for the administrator. A local JSON file or bootstrap remote configuration expresses it like this, here with the tab disallowed:

```json
{
  "coworkSurface": {
    "enabled": false
  }
}
```

Organizations deploying through a plist or the registry make the same choice with the MDM key `coworkTabEnabled`. This control first shipped on 2026-05-27 with Claude Desktop v1.9659.0.